**Is the crypto grant in the Claude Platform on AWS sample key policy just encrypt and decrypt, gated by one condition? That's how I remember it.**

It has three actions and two conditions. In the sample policy for customer-managed encryption keys (CMEK), the statement also allows `kms:GenerateDataKey`:

```json
{
  "Sid": "AllowClaudePlatformOnAWSCrypto",
  "Effect": "Allow",
  "Principal": {
    "Service": "aws-external-anthropic.amazonaws.com"
  },
  "Action": ["kms:Encrypt", "kms:Decrypt", "kms:GenerateDataKey"],
  "Resource": "*",
  "Condition": {
    "StringEquals": {
      "kms:EncryptionContext:anthropic:compartment_uuid": ["<COMPARTMENT_UUID>"]
    },
    "ArnLike": {
      "aws:SourceArn": "arn:aws:aws-external-anthropic:*:<AWS_ACCOUNT_ID>:workspace/*"
    }
  }
}
```

`StringEquals` holds an array of workspace compartment IDs, and only those workspaces can encrypt and decrypt. `ArnLike` confines access to workspaces in the AWS account that hosts your organization, whose ID replaces `<AWS_ACCOUNT_ID>`.